**Q: Where does the test data for the claude-cookbooks RAG evaluation come from, and how does Promptfoo know what to check on each row?**

The data is the same data used in `guide.ipynb`, the tutorial notebook of Anthropic's Retrieval Augmented Generation (RAG) cookbook. For the Promptfoo evaluation, the authors split it into two CSV files, `end_to_end_dataset.csv` and `retrieval_dataset.csv`. They then added a column named `__expected`, with two leading underscores, to each dataset. That column is what allows Promptfoo to run assertions automatically for each row. Both the retrieval evaluation and the end-to-end evaluation in the cookbook rely on this arrangement.